A developer writing raw HTTP against Claude Managed Agents (beta) might expect the stream for one subagent's session thread to copy the session-level path, `/v1/sessions/{session_id}/events/stream`. It doesn't: `stream` follows the thread ID directly, giving `GET /v1/sessions/{session_id}/threads/{thread_id}/stream` with no `events` segment. The SDK naming differs from the URL here, since Python and TypeScript place the method under `events`, as `client.beta.sessions.threads.events.stream`. The operation itself is StreamThreadEvents.